**Worked example: from one Acme comparison to a team skill in Claude Cowork**

A product marketer is asked how her company's product stacks up against a competitor called Acme. She follows Claude Academy's competitive comparison use case, in which Claude Cowork reads competitor materials against a company's positioning and delivers a win/lose/draw verdict as a sales deck and an Excel matrix.

She starts by dragging four files into a folder named `Competitive / Acme` on her machine: Acme's pricing page PDF, Acme's datasheet, her positioning doc and last quarter's comparison deck. In the Claude desktop app she gives Claude access to that folder, then sends her prompt:

```text
Here's the competitor's site, pricing page, and recent announcements, plus our positioning doc. Build a structured comparison: where we win, where they win, and where it's a draw. Output a PowerPoint deck for sales and an Excel workbook with the feature-by-feature matrix.
```

Claude reads the sources from the folder and writes the PowerPoint deck and the Excel workbook back to it.

Next she spends a few minutes telling Claude her own rules: which deck template to use and which columns the matrix should have. To keep those standards for future runs, she turns the task into a skill of her own:

```text
Make what we've done in this task so far into a skill called /competitor-comparison.
```

She reviews the skill and checks whether Claude has already saved it, saving it herself if not.

The finished `/competitor-comparison` skill carries her positioning, deck template and matrix columns. She shares it with her teammates, so that PMM (product marketing), sales enablement and the field give the same answer to the same competitor question.